# How to turn an MCP tool result into content for Claude (Python)

A Model Context Protocol (MCP) server answers a tool call with a `CallToolResult`. Its content blocks differ from those of Anthropic's Messages API, so a client converts them before placing them in the `tool_result` block that it returns to Claude. These steps follow the `tool_result_content` function from MCP's Python client tutorial, which needs MCP Python SDK 2.4.0 or higher.

1. Map each `TextContent` block to a `text` block.
2. Map an `ImageContent` block to a base64 `image` block, but only if its MIME type is one that the Messages API accepts: JPEG, PNG, GIF or WebP.
3. Unwrap an `EmbeddedResource` that holds `TextResourceContents` into a text block with the resource's text.
4. Replace anything else, such as audio, with a placeholder, so the model knows something was there.
5. Remove empty text blocks, which the Messages API rejects.
6. If there is `structured_content` but no non-empty `TextContent`, add the structured content as JSON text.

```python
SUPPORTED_IMAGE_TYPES = {"image/jpeg", "image/png", "image/gif", "image/webp"}

def tool_result_content(result: CallToolResult) -> list[dict]:
    content: list[dict] = []
    for block in result.content:
        if isinstance(block, TextContent):
            content.append({"type": "text", "text": block.text})
        elif isinstance(block, ImageContent) and block.mime_type in SUPPORTED_IMAGE_TYPES:
            content.append(
                {
                    "type": "image",
                    "source": {"type": "base64", "media_type": block.mime_type, "data": block.data},
                }
            )
        elif isinstance(block, EmbeddedResource) and isinstance(block.resource, TextResourceContents):
            content.append({"type": "text", "text": block.resource.text})
        else:
            content.append({"type": "text", "text": f"[unsupported result type: {block.type}]"})

    content = [block for block in content if block.get("text") != ""]
    has_text = any(isinstance(block, TextContent) and block.text for block in result.content)
    if result.structured_content is not None and not has_text:
        content.append({"type": "text", "text": json.dumps(result.structured_content)})
    return content
```

The types used here are imported from `mcp_types`, which is installed together with `mcp`. Note that `has_text` looks only at `TextContent` blocks, so a result whose only text came from an embedded resource still gets the JSON block when structured content exists.